CircleCI's AI-powered PR (pull request) review system was built by one team inside the company. It scans for code issues, analyzes downstream SQL dependencies, flags query optimizations and generates impact summaries. The system deployed in weeks rather than the multiple quarters it would previously have required, according to the case study on CircleCI's work with Claude.